**Q: Does the Claude Code routine trigger have its own error format, or can I reuse my existing Anthropic error parser?**

It uses the standard Anthropic error envelope. When a POST to `/v1/claude_code/routines/{routine_id}/fire` (the experimental endpoint that starts a run of a routine saved in Claude Code on the web) fails, the body looks like this:

```json
{
  "type": "error",
  "error": {
    "type": "not_found_error",
    "message": "<string>"
  }
}
```

The outer `type` is `error`. The inner `error.type` names the kind of failure, such as `not_found_error`, `authentication_error` or `rate_limit_error`, and `error.message` holds a string. Check any logic that depends on HTTP status codes: this endpoint sends `overloaded_error` with status 503, while Claude Platform uses 529. Because the API is experimental, response shapes might change.